**Q: How do I explain which participants count in which analysis when I use the clinical-trial-protocol skill's template? Is there a fixed set of groups?**

Section 9.3, Populations for Analyses, of `FDA-Clinical-Protocol-Template.md` in Anthropic's anthropics/healthcare repository asks investigators to clearly identify and describe the analysis datasets, such as which participants each one includes. The set is not fixed. As a guide, the template says the description may include, but is not limited to, any or all of these:

- Intention-to-Treat (ITT) Analysis Dataset
- Modified Intention-to-Treat Analysis Dataset
- Safety Analysis Dataset
- Per-Protocol Analysis Dataset
- other datasets that may be used for sensitivity analyses